# Review: Setup for a Local Document-Reading MCP Server

**Proposed setup.** A developer wants to run a third-party Model Context Protocol (MCP) server on a workstation to read the documents of one project. It runs as a bare process, its configured root is the home directory, it has read and write access, and its network access is unrestricted. The root was chosen because the server's instructions ask for it.

**Comment 1: the root is too wide.** A filesystem-oriented server should get the narrowest root that works. Pass the specific project directory explicitly through the server's configuration or tool parameters, and never use the home directory.

**Comment 2: the request itself is a warning.** A server that wants a broad root for a narrow job is overreaching. Grant the narrower directory, or choose a different server.

**Comment 3: write access is unnecessary.** The job is reading documents, so mount or grant the directory read-only. A single project directory, read-only, is also the default to fall back on when in doubt.

**Comment 4: the setting alone enforces nothing.** A configuration-level allowlist is a cooperative boundary. An honest server stays inside it, while nothing in the protocol prevents a malicious or compromised one from reading anything its process can reach. Move the server into a sandbox or container where the allowed directory is the only filesystem that exists, and keep the allowlist as well.

**Comment 5: remove the network.** This server operates purely on local files and needs no network. In a container, one flag denies it:

```
--network=none
```

**Verdict.** Changes requested. Resubmit with a container, one read-only project directory and no network.